**Q: Checklist please: what must the MCP server itself satisfy for Managed Agents workload authorization grants?**

Three things. For agents in Claude Managed Agents to reach it through workload authorization grants (short-lived JWTs that your authorization server exchanges for access tokens; beta, by request), the MCP server must:

1. Implement [MCP authorization](https://modelcontextprotocol.io/specification/2025-11-25/basic/authorization), whose metadata is also how Anthropic discovers your token endpoint.
2. Use the streamable HTTP transport.
3. Have a public `https` URL on the default port, such as `https://mcp.example.com/mcp`.

A plain `http` address, a URL with a custom port or a host that isn't public doesn't meet the third requirement. Your OAuth authorization server has its own separate requirements.